**I'm a bench biologist and have barely touched a chatbot. Is Claude Academy's AI Fluency for Scientists aimed at computational people, or could I follow it? My free time comes in short gaps between incubations.**

You are in the intended audience. AI Fluency for Scientists (beta) on Claude Academy is written for working scientists in the life sciences, and that covers bench, computational and clinical researchers alike. No AI experience is needed to start. The format also suits short gaps, because each lesson takes 2 to 7 minutes. Most of the lessons are hands-on exercises in Claude, so expect to spend much of that time trying things yourself instead of only reading.